**I assume the custom range for the Enterprise Search digest only takes a full calendar date in year-month-day form. Is that correct?**

No, it also takes a relative day. The digest command in Anthropic's Enterprise Search plugin (repository anthropics/knowledge-work-plugins) sets a custom time range through the `--since` flag, and the skill's own examples include a relative word, a weekday name and a date:

```
--since yesterday
--since Monday
--since 2025-01-20
```

The `--since` flag is the alternative to the two fixed windows. Those are `--daily`, which covers the last 24 hours and is the default, and `--weekly`, which covers the last 7 days.